Between 8 and 15 one-line facts, with citations, go under the heading "Key facts" near the end of a trial's analysis document in the Clinical Trial Forecast skill. Two more headings complete the document after that: "Gaps and paper requests" and then "Adjacent findings". Claude is told to finish the `analysis_markdown` output with these three parts by the `trial_checklist_condense` prompt in anthropics/life-sciences.